**Total beginner here. I want to tag support tickets in bulk for very little money, and a friend mentioned Claude Haiku 5.5. What does it cost and what do I get?**

Claude Haiku 5.5 is priced from $0.10 per million input tokens and $0.50 per million output tokens. Note the word "from": those are starting prices, so check Anthropic's full price list before you fix a budget.

The model has a 1M-token context window and can produce up to 128K output tokens on the synchronous Messages API. It supports adaptive thinking, meaning that the model decides how much to think, steered by the `effort` parameter. On the Claude API, `effort` defaults to `medium` for Claude Haiku 5.5. Its reliable knowledge cutoff is June 2026.